**First week on the job, and I see Google Cloud listed twice among the places to run Claude Haiku 5.5. Is that a typo?**

Both entries are real. Claude Haiku 5.5 is available on Google Cloud in two forms: Claude Models on Google Cloud (Google managed) and Claude Models on Google Cloud (Anthropic managed). The names are the same apart from the part in parentheses, which says whether Google or Anthropic manages the offering.

The model ID doesn't distinguish them, because both use `claude-haiku-5-5`, the same string as on the Claude API. When you talk with your team about your Google Cloud setup, say "Google managed" or "Anthropic managed" so that everyone means the same one. Together they make up two of the model's seven platforms.